Adding collaborators to a file, listing them and modifying a collaborator's role each have a named tool on the Claude marketplace: `canvas_add_file_collaborators`, `canvas_list_file_collaborators` and `canvas_modify_file_collaborator_role`. A file's general access setting has two more, `canvas_get_file_general_access_setting` for getting it and `canvas_modify_file_general_access_setting` for modifying it. These five collaborator and general access tools are part of the Zoom Canvas listing.